**Claude Design: two places, two settings**

Claude Design can be used by a Team or Enterprise organization in two places. The first is inside conversations and the Artifacts tab, where it is enabled through the Design template. The second is standalone Claude Design at claude.ai/design, which is due to close. Each place has its own setting, and an admin who turns on one of them has not turned on the other.